"Can I see spend per property, and also per region?" asks the finance lead of a hotel group. Each hotel has its own Claude project, labeled with a region, and the developer would rather not add up the totals in his own code.

The Usage and Cost Analytics API on Claude Platform does the split through `group_by[]`. Grouping by project and project tag is in beta (beta header `analytics-usage-cost-2026-08-24`) and works on both the usage and cost endpoints.

One row for each project:

```text
group_by[]=claude_project_id
```

One row for each value of the project tag whose key is `region`:

```text
group_by[]=tags.claude_project[region]
```

The text inside the brackets is the organization's own tag key, so it changes from one report to another. The `claude_project` part is fixed and must be sent exactly as written.